**Q: My anthropic-sdk-typescript PR is only a bug fix that changes which error type gets thrown. I figure it doesn't need a visible changelog note, so I can type the entry as `test` or `ci`. Okay?**

That fails twice. First, the repository's `CLAUDE.md` contributor guide says a change users will notice gets a changelog note even when it fixes a bug. It names a different error type as one such change, and rejecting input that used to be accepted as another.

Second, `test` and `ci` are hidden commit types, so CI fails a PR whose entry uses one, with or without a `!`. An entry's type must be one of `feat`, `fix`, `perf`, `revert`, `chore`, `docs`, `style`, `refactor` and `build`.